**Adding async tool support to a thread that already started**

Once a Claude Messages API message thread is under way, its continue requests (every request after the first) have no way to send `tools`. A developer who finds the wait tool missing for async tools therefore can't add it there. The remedy is a new create request, the kind that starts a thread, with the conversation replayed and the wait tool declared. Because `tools` is now different, some models need the `thinking` blocks left out. Declaring the wait tool on the original create request avoids this replay.